**Does every platform that offers Claude's Agent Skills support them fully, or is there fine print somewhere?**

Agent Skills, the modular packages of instructions and resources that extend Claude, are stable on four platforms:

- Claude API
- Claude Platform on AWS
- Claude Models on Google Cloud (Anthropic managed)
- Microsoft Foundry (hosted on Anthropic)

The noted restrictions belong to Microsoft Foundry, and there are two. Support applies only to deployments hosted on Anthropic. In addition, Foundry does not support the skill version download endpoint, `GET /v1/skills/{skill_id}/versions/{version}/content`, so any tooling that fetches a skill version's content through that path won't work there.